`is set, so dangerous rm commands can run without a prompt` is one of the startup notices Claude Code prints about `CLAUDE_CODE_EVEN_MORE_DANGEROUSLY_SKIP_PERMISSIONS` (v2.1.311 or later). It means that removals targeting critical paths, such as your working directory itself, can run with no prompt in `bypassPermissions` mode once managed settings and plugin hooks have loaded. Removals can still get a prompt or denial from another cause, such as a deny or ask rule on Bash. A session showing this notice should be in an isolated environment whose contents you can afford to lose.